Enriching leads consumes credits, and a user of the Apollo plugin for Claude Code and Cowork is to learn the exact number before enrichment begins. Claude is instructed to state that count ahead of calling `mcp__claude_ai_Apollo_MCP__apollo_people_bulk_match`. The instruction is the credit warning attached to the fifth step, enriching the top leads, of the `/apollo:prospect` skill.